**`course_title` and `badge_issued_at` in Claude Academy enrollments**

Both of these fields of a Claude Academy enrollment, as read with the Admin API, can be `null`. `course_title` gives the course's title in English, such as `Claude Code 101`, and is `null` when the course isn't offered to your organization. `badge_issued_at` gives the UTC time at which the member got the course's badge, and is `null` when the member doesn't have that badge.